Anthropic does not reach a customer-held Enterprise Frontier Safeguards (EFS) S3 bucket through a single IAM role. Its CloudFormation template splits the work by purpose. Writing goes through the role ending in `-ingest`, reading through `-read`, maintenance through `-maintenance`, media erasure through `-media-erasure`, and "Test setup" plus later checks through `-verify`. These five are part of a set of seven. Each suffix follows a shared prefix built from RoleDigest, the stack's 20-character value, giving full names of the form `anthropic-efs-${RoleDigest}-<purpose>`.